# Code review: moving a Claude apps gateway config from GKE to Cloud Run

A teammate is adapting the Google Cloud example of Claude apps gateway (not a supported production deployment) to Cloud Run behind an internal load balancer, with Google Workspace sign-in. The draft `gateway.yaml` kept these lines:

```yaml
oidc:
  client_secret: ${file:/secrets/oidc-client-secret}
  scopes: [openid, profile, email, offline_access]
session:
  jwt_secret: ${file:/secrets/jwt-secret}
store:
  postgres_url: ${file:/secrets/postgres-url}
```

**Secret references.** The `${file:/secrets/...}` form suits GKE, where the Secret Manager CSI driver mounts secrets as files. Cloud Run cannot put several secrets in one directory. There only `gateway.yaml` is a mounted file, and the other three secrets arrive as environment variables.

**Refresh tokens.** Google ignores `offline_access`. Drop it and add `extra_auth_params` with `access_type: offline` and `prompt: consent`.

**Failover.** Consider uncommenting `readiness_grace_seconds`, which keeps the readiness probe passing while Cloud SQL fails over.

**Upstream.** Use `auth: {}` so that calls to Google Cloud's Agent Platform rely on Application Default Credentials from the runtime service account. The region should offer your models, or be `global`.

The revised file:

```yaml
listen:
  host: 0.0.0.0
  port: 8080
  public_url: https://claude-gateway.internal.example.com
  trusted_proxies: [169.254.0.0/16, <your-proxy-only-subnet-cidr>, <your-load-balancer-ip>]

oidc:
  issuer: https://accounts.google.com
  client_id: <your-oauth-client-id>
  client_secret: ${OIDC_CLIENT_SECRET}
  allowed_email_domains: [example.com]
  scopes: [openid, profile, email]
  extra_auth_params: { access_type: offline, prompt: consent }

session:
  jwt_secret: ${GATEWAY_JWT_SECRET}

store:
  postgres_url: ${GATEWAY_POSTGRES_URL}
  # readiness_grace_seconds: 300

upstreams:
  - provider: vertex
    region: <your-region>
    project_id: <your-project>
    auth: {}
```